**Q: What do the FFmpeg options mean in the conversion command for Zoom Video SDK virtual-mic audio?**

The Zoom plugin's "Send Raw Audio" example (anthropics/knowledge-work-plugins) prepares audio for a virtual microphone with a command like this:

```cmd
ffmpeg -i input.wav -f s16le -ar 32000 -ac 1 output.pcm
```

Three flags matter:

| Flag | Meaning |
|---|---|
| `-f s16le` | 16-bit signed little-endian PCM |
| `-ar 32000` | Sample rate of 32000 Hz, which is required |
| `-ac 1` | Mono channel |

Together they match the audio format the Zoom Video SDK for Windows expects from a virtual mic. The example singles out the sample rate with a warning, because the SDK requires exactly 32000 Hz.